Version 1.19.0 of `@anthropic-ai/sdk` is the floor for the reference custom tool loop, the TypeScript client that answers tool calls in Claude Managed Agents (beta) sessions and survives reconnects and restarts. It is the first version with permission policies on custom tools, the mechanism by which a call can pause for approval. Later versions also work. The package is installed with:

```bash
npm install @anthropic-ai/sdk
```

Confirm that the installed version is 1.19.0 or later before you use the loop.